A furniture-restoration shop starts a new Claude Managed Agents session for each quote, and its developer assumes that the agent's notes on finishes and suppliers have to be recreated every time, as if they died with the run.

A memory store (public beta) has a longer life than that. The store, whose ID starts with `memstore_`, is scoped to the workspace and not to any single session, and its small text documents persist across sessions. It is created once. Each session that needs it names it in `resources[]` at creation time, as this Python call does:

```python
session = client.beta.sessions.create(
    agent=agent.id,
    environment_id=environment.id,
    resources=[
        {
            "type": "memory_store",
            "memory_store_id": store.id,
        }
    ],
)
```

Here `store`, `agent` and `environment` are objects created earlier. Next week's quote passes the same `store.id` and finds the same documents.